Last week Nadia asked Claude to review every push on her refactoring branch by commenting `@claude review always`. Now she is only tidying wording and no longer wants each commit to set off a review. Her repository is set to **Once after PR creation**.

Code Review, the managed service for GitHub pull requests, has a command that ends the subscription:

```text
@claude review stop
```

`@claude review off` and `@claude review pause` are equivalent. The command ends the pull request's subscription to push-triggered reviews. It doesn't start a review, and it doesn't cancel one that is already running. Claude replies with a comment instead of a check run, so Nadia looks for that reply. The command is meant for subscribed pull requests in repositories set to **Manual** or **Once after PR creation**; under **After every push**, reviews on pushes continue.